**How to put the Bufo frog on a claude-desktop-buddy device**

The claude-desktop-buddy repository from Anthropic includes an ESP32 desk pet that pairs with Claude for macOS and Windows. Its example character pack, a set of animations for the pet's display, is the frog Bufo, stored in `characters/bufo`. There are two ways to install it.

1. **Drag and drop.** Take the `characters/bufo` folder and drag it onto the Hardware Buddy window.
2. **Flash over USB.** Run the repository's flashing script with the folder path as its argument:

```bash
python3 tools/flash_character.py characters/bufo
```

Both methods take the folder itself as input. Inside it are fifteen GIFs and a manifest that assigns them to the pet's seven states, nine of those GIFs being idle variants that give the home screen a rotation of blinks and glances.

Before reusing the images, note where they come from. The GIFs belong to the community bufo emoji set hosted at bufo.zone, and the repository's MIT license does not cover them. The bufo README directs readers to the `LICENSE` file at the top level of the repository for this point, so the fact that the repository is MIT-licensed should not be taken to extend to the frog artwork in the bufo folder.